The `/mcp` tool list in Claude Code was improved in version 2.1.283. It shows more tools at once, scrolls with the page keys and the mouse, and marks tools your organization blocked with a warning icon. MCP tool results improved as well: images returned by MCP tools are also saved to a file, so Bash, Read and other tools can open them.

```
/mcp
```